**Before and after: answering several waiting calls in one request**

A Claude Managed Agents (beta) session goes idle with two tool calls pending. It emits `session.status_idle` with `stop_reason.type` set to `requires_action`, meaning it has nothing else to do, and `stop_reason.event_ids` names both calls. An application can watch the event stream for this, or subscribe to webhooks to hear when a session pauses for input. The list can also include custom tool calls that need a custom tool result, so confirm only those whose `evaluated_permission` is `"ask"`.

**Before.** The Python code sends one `user.tool_confirmation` event per request. This one allows a call:

```python
client.beta.sessions.events.send(
    "sesn_011CZkZAtmR3yMPDzynEDxu7",
    events=[
        {
            "type": "user.tool_confirmation",
            "tool_use_id": "sevt_011CZkZbMpR8aS3Wtv5Yq2Ln",
            "result": "allow",
        },
    ],
)
```

A second request to the same method then carries the denial.

**After.** The `events` list accepts confirmations for several calls, so both decisions travel together:

```python
client.beta.sessions.events.send(
    "sesn_011CZkZAtmR3yMPDzynEDxu7",
    events=[
        {
            "type": "user.tool_confirmation",
            "tool_use_id": "sevt_011CZkZbMpR8aS3Wtv5Yq2Ln",
            "result": "allow",
        },
        {
            "type": "user.tool_confirmation",
            "tool_use_id": "sevt_011CZkZcNqT9bT4Xuw6Zr3Mo",
            "result": "deny",
            "deny_message": "Do not create issues in the production project. Use the staging project.",
        },
    ],
)
```

Each entry keeps the same fields: `type`, the tool-use event's ID in `tool_use_id`, a `result` of `"allow"` or `"deny"` (`Result` in C# and Go), and `deny_message` to explain a refusal.

The denied tool does not run. The agent gets a tool result stating that the call was rejected, and the `deny_message` is part of it, so the pointer to the staging project reaches the agent. With every blocking call resolved, the session continues. Sessions with async tools might never emit the idle event, so they should answer from each tool-use event.